**`defer_loading` moves into `configs`**

`defer_loading` is one of the options to relocate when a Claude computer use integration upgrades from `computer_20251124` or `computer_20250124` to `computer_toolset_20260801`. The toolset entry does not support it at the entry level, so it moves into the `configs` object. There is a consistency rule too: every enabled member tool, such as `screenshot`, `left_click` or `type`, must be given the same value. The toolset is a client toolset, and any other option that client toolset entries do not support has to be removed in the same migration.